Yuki Kitamura, promotion leader in the AI Center of Excellence (AI-CoE) at Nomura Research Institute (NRI), said in Anthropic's case study: "What surprised us was how Claude could understand and follow complex instructions where other AI models had more trouble." The case study also credits Claude's comprehension of Japanese language nuances with making it the optimal choice for NRI's document review system. Kitamura's remark refers to Claude without a version; the model that the case study names as top performer in NRI's internal benchmarks is Claude 3.5 Sonnet.